**My customer's EFS bucket has a user profile ID. Can I still reuse the `RoleDigest` value shown in the Claude Console?**

No. In the Enterprise Frontier Safeguards (EFS) CloudFormation template, taking the Console's value is an option only when there is no `UserProfileId`. With one, you must compute it in bash or zsh:

```bash
printf %s 'anthropic-efs:<OrganizationId>:<UserProfileId>/<BucketName>' |
  sha256sum | cut -c1-20
```

The result is the first 20 characters of that string's SHA-256 hash and matches `^[0-9a-f]{20}$`. On a Mac without `sha256sum`, substitute `shasum -a 256`.

For a bucket with no user profile ID, drop that part and its colon, so the string is `anthropic-efs:<OrganizationId>/<BucketName>`. The value has to be right, because Anthropic cannot find the roles under any other one.